Unicorns Exchange is named as a firm not authorized to buy or sell Anthropic shares in Anthropic's Help Center article "Unauthorized Anthropic stock sales and investment scams," originally published February 11, 2026. Any sale or transfer of Anthropic stock, or of any interest in Anthropic stock, offered by a firm on that article's list is void. Anthropic will not recognize such a transaction on its books and records.